**Q: We run Claude for Outlook through a cloud provider instead of connecting to Anthropic. So Anthropic never sees our email, correct?**

That depends on the provider. When Claude for Outlook connects through a third-party platform, the prompt goes only to the inference endpoint you configured, meaning the service that runs the model. Examples are Amazon Bedrock, Vertex AI, Microsoft Foundry, and an LLM gateway.

On Amazon Bedrock, on Vertex AI, or on a gateway that routes to either of them, no mailbox content reaches Anthropic.

Microsoft Foundry is the exception to your assumption. There, Anthropic operates the Claude models and processes prompts as an independent processor for Microsoft, so the mailbox content in those prompts is handled by Anthropic in that role.